Diego maintains a logistics service and thinks the automated feedback on his pull requests should dig deeper. He would also like it to run at different times than it does now. His first idea is to write both wishes into the repository's instruction files.

Code Review, the pull request reviewer in Claude Code, handles these two things through settings. How thorough a review is depends on the review level. When reviews run depends on the **Review runs** setting. An Owner changes both, so Diego's next step is to ask an Owner for the change. The files he commits, `CLAUDE.md` for project instructions and `REVIEW.md` for review-only instructions, serve a different purpose: they tune what Code Review flags, such as which findings count as serious and which paths to skip.